Specifying packages for an environment on the Claude platform carries an extra condition when that environment's networking is `limited`. In the beta Environments API, packages are set through `BetaPackagesParams`, and under `limited` networking that object needs one networking field set to `true`. The field in question is `networking.allow_package_managers`.

```
networking.allow_package_managers: true
```